A drug safety physician reviewing an immunotherapy study asks which patients the treatment itself might endanger and which heart conditions should keep people out.

The clinical-trial-protocol skill in Anthropic's GitHub repository anthropics/healthcare has Claude cover both in Section 5.2. Its 3-5 intervention-contraindication exclusions include hypersensitivity or allergy, prior severe reaction, and conditions precluding safe administration. The rest depends on the product: devices get anatomical contraindications, and drugs get class-specific ones, such as autoimmune disease for immunotherapy. The 2-3 cardiovascular exclusions are uncontrolled hypertension, with the threshold defined; recent MI (myocardial infarction), unstable angina or CABG (coronary artery bypass grafting); and significant arrhythmia or QTc prolongation, a lengthened heart-rhythm interval. The skill's protocols are preliminary and are not medical, legal or regulatory advice.